**Design note: a conversation store for Claude models with preserved thinking**

*Context.* We are building the storage layer for a tutoring app that calls Claude Sonnet 5.5 and sometimes Claude Opus 5.5 through the Claude API. Both models have preserved thinking, under which a resent thinking block (Claude's reasoning from an earlier turn) is tied to the `system` prompt, the `tools` and all messages ahead of it.

*Decision 1: rows are inserted, never updated.* Editing anything that precedes a thinking block makes that block fail the prefix check. The request can then be rejected with a 400 error, and `The block is bound to a different conversation` is the message to watch for. New content goes at the end only.

*Decision 2: assistant turns are saved whole.* We persist each turn exactly as the API returned it and replay it untouched, with no reformatting or trimming.

*Decision 3: `system` and `tools` are fixed per conversation.* They are written once at creation and reused on each request.

*Decision 4: one log per conversation, whatever the model.* The model ID is a property of the request. We rejected a schema with a history per model, and we rejected filtering out thinking before a switch. Neither is needed: when the new model can't use a block, the API drops it for that single request, raises no error, and Claude replies without that reasoning.

*Consequence.* Since the API leaves our messages alone and does not count its own drops as conversation changes, blocks from both models remain valid when a student moves from one to the other and back. In a model switch, only a delete on our side would lose reasoning permanently.